# Code review: WebSearch and advisor entries in Claude Code permission rules

A teammate submitted this settings change, described as "limit searches to our docs host and block the advisor". Both entries are incorrect:

```json
{
  "permissions": {
    "allow": ["WebSearch(docs.example.com)"],
    "deny": ["advisor"]
  }
}
```

**Comment on the `allow` entry.** A specifier is the part in parentheses after a tool name, as in `Agent(web-fetch)`. Permission rules for WebSearch, the search tool built into Claude Code, don't take one. The only form is a bare `WebSearch` in `allow` or `deny`.

Scoping by host happens inside the tool call. Claude can pass `allowed_domains` to include only certain hosts, or `blocked_domains` to exclude hosts. A single call can't combine the two lists.

**Comment on the `deny` entry.** The advisor tool is a server tool, which means that the API runs it and Claude Code doesn't implement it. It has no name that a permission rule can reference. A hook matcher won't work as a substitute, because the advisor has no name for matchers either. Remove the entry.

**Revised version.** This allows web search as a whole:

```json
{
  "permissions": {
    "allow": ["WebSearch"]
  }
}
```

If the team would sooner block the tool, the same bare `WebSearch` string goes under `deny`.